**Claude Code says `spend limit unavailable`. Same thing as hitting my cap, right?**

No. `spend limit unavailable` means the Claude apps gateway that Claude Code connects through couldn't read its spend records. It blocked your request without checking your cap, so the message doesn't tell you whether you are over it.

The message for actually reaching the spend cap that your gateway operator set is `spend limit reached`. If `spend limit unavailable` keeps appearing, tell your gateway operator.